**From `coordinator` to `multiagent_20261001`**

A Managed Agents subagent team that Claude Code builds on `multiagent_20261001`, with dynamic workflows enabled by default, reflects a change released on October 22, 2026. Before version 2.1.309, the same kind of team was built on `coordinator`. The part of Claude Code responsible for this choice, and the part that the release modified, was the `/claude-api` skill.